**Why a peer message can look cut short on older Claude Code versions**

If an Agent SDK app written in TypeScript shows only the first message of a merged turn from a teammate, subagent or other Claude Code session, check the Claude Code version. Releases earlier than v2.1.299 put just that first message into the peer origin's content field. The remedy on those releases is to display the message text (`message.content`) as plain text, tags and notes included, for all peer messages and not only for those that lack the field. The field to avoid there is `body`.